**Narrowing or exporting the Claude Code session list**

There are three ways to look at Claude Code background sessions from one command. For the interactive screen called agent view, a research preview feature, run `claude agents` alone. To see only the sessions that were started under a particular directory, give that directory with `claude agents --cwd <path>`. For output a script can read, where the sessions are printed as a JSON array and the command exits right after, use `claude agents --json`.